**Logged in to Claude in Word, asked again in Excel**

A marketing coordinator logged in to Claude in Word this morning, and Excel is now prompting her to log in too. Her company manages the add-in from the Enterprise Admin Console, and she uses her Claude account.

Claude for M365 keeps the sign-in in local storage, the browser copy. Where Office provides storage for the add-in, it also writes a second copy there and reads that copy back whenever the browser one is missing.

Her setup is the exception. A Claude account sign-in to an organization that manages the add-in from the Enterprise Admin Console is kept only in local storage, with no second copy. Every Office app on macOS has its own storage, and two Office apps on Windows can have separate storage, so members can be asked to log in again in another app. She logs in once more in Excel.